Role exclusions in Inference hooks (the Claude Enterprise feature that has your AI security server allow or deny requests) take members out of inspection, within several limits. The role selector offers only custom roles that your organization created, and built-in roles don't appear. Holding an excluded role is not enough: the member must also be set to **Custom roles** to be left out. An exclusion covers a user's interactive sessions. Anyone who changes the exclusions needs identity management permission.